A release manager named Yusuf needs his mobile team to stay on a known-good build of their formatting plugin while its authors keep committing. His current method is a chat message asking people not to update.

A Claude Code marketplace offers three ways to hold users on one version:

- **`ref` and `sha` on the plugin entry.** For a `github`, `url`, or `git-subdir` source, `ref` names a branch or tag and `sha` names a commit.
- **`#<ref>` on the add command.** Users who add `your-org/your-marketplace#stable` get that branch or tag of the catalog.
- **`<plugin>--v<version>` tags.** A dependency's version range resolves against these tags.

Yusuf wants to fix a single plugin, so he sets `ref` on its entry in `marketplace.json`:

```json
{ "name": "code-formatter", "source": { "source": "github", "repo": "your-org/code-formatter", "ref": "stable" } }
```

A changed entry gives users a new copy only when the plugin's computed version differs from theirs.